The 44 DeepResearch Bench II tasks scored for every model let Anthropic compare three Claude models at default effort on the Messages API. Claude Opus 5.5 finished 2.4 points ahead of Claude Sonnet 5.5 and cost 1.5 times as much per task. Claude Fable 5.2 cost 2.9 times what Opus 5.5 cost and scored 1.9 points below it. Against Sonnet 5.5, Fable 5.2 cost 4.3 times as much with no measurable gain. Across all 50 tasks, the Opus 5.5 lead over Sonnet 5.5 is not measurable.